New hires at a crossword-puzzle studio keep asking the lead developer the same thing about the clue-writing tool, which runs on the Claude API: does somebody at Anthropic sit and read the requests? The developer wants a correct two-sentence reply for the onboarding wiki.

The tool's workspace uses Enterprise Frontier Safeguards (EFS), a beta offering that gives eligible organizations Zero Data Retention with Claude's most capable models. In an EFS workspace, Anthropic Human Review is always off, so that route to a human reader at Anthropic is closed. The wiki should not say that nothing is checked, however. Automated safety monitoring, which looks for patterns of misuse across many requests, still examines the traffic, and no person sees the content at that step. Under EFS, the studio's own team reviews any findings.